A startup CFO would rather open one tidy file than scroll through long chat output about gains, holdings and problems. The tres-cost-basis skill for the TRES Finance plugin in Claude Code recommends exactly that: Claude generates an HTML dashboard file with styled tables for both asset groups (those with cost basis data and those without) plus a summary of financial issues. The file is saved to the outputs folder and the link is shared with the user.

The skill also fixes how numbers look. Fiat values of $1M or more are written as "$X.XXXM", values of $1K or more as "$X.XXK", and anything smaller as "$X.XX". Gains carry a "+" prefix and losses a "-" prefix. The millions format keeps three decimals, while the thousands and plain dollar formats keep two.